**Is there a separate safety report for Claude Mythos 5.1, or only one for Claude Fable 5.1?**

One document covers both. Claude Fable 5.1 and Claude Mythos 5.1 share a single system card, which is Anthropic's write-up of the safety evaluations and deployment decisions for the two models. It is published at https://www.anthropic.com/claude-fable-5-1-mythos-5-1-system-card.

Claude Mythos 5.1 (`claude-mythos-5-1`) is the same model as Claude Fable 5.1, with the same specifications and pricing. What differs is access: Claude Mythos 5.1 is available only to organizations verified through Anthropic's verification programs, such as the Cyber Verification Program. Whichever of the two models you are evaluating, that joint system card is the one to read.